**Getting a pipeline review every Monday**

A sales team that wants a weekly view of its pipeline can have one posted to its channel on a schedule such as every Monday, with the content coming from the CRM connected to that channel. Control is shared: any channel member can later list the scheduled post or turn it off by referring to its name. Claude Tag, added to the channel as @Claude, provides this through a feature called a routine.